**Reference: The Tools of Minutes Conversation Memory**

Minutes Conversation Memory, a Claude marketplace plugin that gives AI clients recall of locally recorded meetings, voice memos and dictation, provides 34 tools. It also supplies 11 resources, an interactive MCP App dashboard and 6 prompt templates. The table sorts 24 of the tool names into three groups by theme.

| Group | Tools |
|---|---|
| Capture | `start_recording`, `stop_recording`, `start_dictation`, `stop_dictation`, `start_live_transcript`, `process_audio`, `add_note`, `get_status`, `list_processing_jobs` |
| Retrieval | `list_meetings`, `search_meetings`, `get_meeting`, `search_context`, `get_moment`, `get_screen_context`, `activity_summary` |
| People and analysis | `get_person_profile`, `relationship_map`, `track_commitments`, `research_topic`, `consistency_report`, `get_meeting_insights`, `list_voices`, `confirm_speaker` |

**Note on the engine.** Minutes needs its local component, the Minutes engine, which the extension normally downloads on first run. If it is absent, the tools are still listed, and each one says what is missing. A user whose machine is offline, or whose platform has no published binary, installs the engine from https://useminutes.app. That page offers a free desktop app for macOS and Windows, which bundles and updates the engine, and a CLI for Linux.

**Note on answers that span meetings.** Cross-meeting relationship answers are rebuilt from bounded live snapshots of policy-authorized material, meaning content that the access policy allows. A second category is currently blocked: compatibility-only derived insight and annotation reads still fail explicitly, and will do so until their source provenance can be revalidated.